The `content_too_large` error from the Claude API's web fetch tool can also arise for content that is not text, HTML, or PDF, such as a ZIP file. The API estimates whether that content fits in the remaining context window, and if it won't, the result can be this error. Fetches made from dynamic filtering, where Claude runs code to filter fetched content before loading it into context (`web_fetch_20260209` or later), skip this check.